Before the season brochure goes to print, a community theatre's volunteer developer wants to skim what Claude produced for forty plays. The synopses were submitted together from Ruby as a Message Batch, the job has ended, and he only needs a readable list in the terminal with a label on each line.

In the Claude Ruby SDK, `results_streaming` supplies the entries one by one; there is no `batches.results` method. Every entry carries a `result` and the `custom_id` that was set on the request.

```ruby
client.messages.batches.results_streaming(batch.id).each do |entry|
  result = entry.result
  puts "[#{entry.custom_id}] #{result.type}"
end
```

The label has to come from `entry.custom_id` and not from a line counter, because results arrive in any order. For entries whose type is `:succeeded`, the synopsis itself is in `result.message.content`.